**Saving results from many threads to one JSON file**

Parallel subagents in Anthropic's orchestration-mode example (Claude API, Python SDK) record their results from many threads into one shared journal file. Two techniques guard those saves. A `threading.Lock` covers the sequence of rereading the file, adding the new entry and writing it out. The data first goes to a temporary file with a `.tmp` suffix, which then replaces the journal in an operation that is atomic on both Windows and POSIX. Both steps live in the function `journaled(prompt, compute)`.

```python
temp = f"{JOURNAL_PATH}.tmp"
with open(temp, "w") as file:
    json.dump(journal, file)
os.replace(temp, JOURNAL_PATH)
```